**Will Claude Desktop restart itself after we install an update manually?**

*We block auto-updates and push versions ourselves on a third-party deployment. I figured the app would restart on its own eventually, but people leave it running on the old build.*

On third-party deployments that restart is off unless you enable it. The key is `installedUpdateEnforcementEnabled` ("Restart to apply installed updates"), a boolean supported since version 3.6556.1. With auto-updates blocked through `disableAutoUpdates`, it makes Claude Desktop restart itself to apply a newer version that was installed while the app was open. Claude may stay closed afterward.

Outside third-party deployments, an unset key follows Anthropic's rollout, and setting it to `false` keeps the restart off.